**Briefing for finance and legal approvers: Enterprise Frontier Safeguards on Claude Platform on AWS**

Approvers who sign off on Enterprise Frontier Safeguards (EFS) need to know four things: the terms, the bill, the exit, and one exclusion.

**Terms.** EFS is in beta. It is offered under the organization's agreement with Anthropic, for example the Internal use only terms, the Commercial Terms of Service, and the Service Specific Terms.

**Bill.** Anthropic doesn't charge for EFS. The spending appears on the cloud provider's invoice, which covers:

- storage
- reads and writes
- key operations
- any applicable network transfer

Because Anthropic reads and writes the bucket from its own regions, the network transfer line can be affected by that traffic.

**Exit.** EFS uses customer-owned storage, meaning an Amazon S3 bucket in the organization's cloud account. Moving to a different bucket is possible, and so is ceasing to use the bucket, but ceasing takes the workspace off EFS. One side effect may outlast the decision: customer-owned storage can permanently turn on Access Transparency, which records Anthropic personnel access to covered data. A bucket should be planned for a single Anthropic organization rather than shared among several.

**Exclusion.** Protected health information (PHI) must not be sent to a workspace that uses EFS, since EFS is neither a HIPAA-eligible service nor covered under a Business Associate Agreement (BAA). Any workload with PHI needs a separate organization that has HIPAA readiness turned on. That setting requires a BAA with Anthropic, which in turn rules out EFS on two other platforms.